`client.beta.sessions.events.send(...)`, a beta session method of the Anthropic Python SDK, can run under an OpenTelemetry span that belongs to your application. It takes a session ID and a list of events, here one `user.message` event with a text block. Called inside `tracer.start_as_current_span(...)`, its SDK span is contained in your span, and the Claude API span is contained in the SDK span. The `session` object is an existing session.

```python
from opentelemetry import trace

tracer = trace.get_tracer("my-service")

with tracer.start_as_current_span("summarize_issues"):
    client.beta.sessions.events.send(
        session.id,
        events=[{"type": "user.message", "content": [{"type": "text", "text": "Summarize the open issues"}]}],
    )
```